`GOOGLE_APPLICATION_CREDENTIALS` and `GCE_METADATA_HOST` configure Claude Code's self-hosted Agent Proxy on Google Cloud. The first, with no default, is the path of a credential file for the proxy's Google Cloud identity, used in place of the metadata server. The second is the metadata server's IP address, with an optional port, and defaults to `169.254.169.254`. An IPv6 address goes in brackets. A host name in `GCE_METADATA_HOST` is refused, and the proxy doesn't send session traffic to that address.

```bash
export GOOGLE_APPLICATION_CREDENTIALS=/path/to/credential-file
```